Sometimes a Claude request goes through even though the history before its `thinking` blocks was edited, and the preserved-thinking prefix check leaves a record without rejecting anything. This can happen when `prefix_mismatch_behavior` has been given no value, since defaults differ by model and surface. It should not be read as lasting permission, because a later request may be refused with a 400. The name for this record-only outcome is `thinking_mismatch_allowed`.